**Q: My company gets its Claude models through Azure's Microsoft Foundry. Can I point the Claude Code command-line tool at that?**

Yes. The Claude Code CLI can be configured to use Claude models through Microsoft Foundry. Enabling it has three parts. First, provision a Microsoft Foundry resource and create deployments of the Claude models inside it. Second, configure Azure credentials, using an API key, Microsoft Entra ID or a bearer token. Third, set the environment variables that switch on the Foundry integration, starting with `CLAUDE_CODE_USE_FOUNDRY=1` and the name of your resource. The deployment names you chose are afterwards set as Claude Code's model variables. These steps apply to the CLI; the **Code** tab of the Claude Desktop app is configured in the app.